**Troubleshooting: what an MCP client sends when sampling fails or is refused**

**Applies to:** Model Context Protocol (MCP) clients that support Sampling under protocol version `2026-07-28`. Sampling is the mechanism by which a server requests a language model completion through the client. That version deprecates it: new implementations SHOULD NOT adopt it, and existing ones SHOULD move to integrating directly with LLM provider APIs.

**Situation 1: the user clicked deny, and the client has no completion to return.**
No error report is required. The client does not need to replay the initial call with an error message. With the `InputRequiredResult` pattern, the server is not waiting for a response, so a refusal leaves it with nothing to be released from.

**Situation 2: an error occurred while the client was handling the sampling request.**
The answer is the same as for a refusal. Because the `InputRequiredResult` pattern does not leave the server waiting, the client has no obligation to repeat the initial call in order to carry the error back.

**Situation 3: the client has no deny path at all.**
This falls short of a recommendation. Clients SHOULD implement user approval controls, and there SHOULD always be a human in the loop who can deny a sampling request. Applications SHOULD offer UI that makes requests easy to review, let users view and edit prompts before they are sent, and present generated responses for review before delivery. The protocol does not mandate a particular interface pattern, so the form of these controls is up to the application. Once a deny option exists, Situation 1 describes what follows when someone uses it.